Gareth, an IT operations manager, inherits his university's Claude deployment from a colleague who has moved to another department. He is writing a handover checklist and wants to know which management controls he should learn.

Claude for Education comes with administrative features that administrators should become familiar with. They include audit logs, purchasing and managing seats, custom data retention controls, user feedback settings, and the ability to disable public projects. The Claude Help Center covers each one:

- "How to access audit logs"
- "Purchase and manage seats on Enterprise plans"
- "Configure custom data retention controls"
- "Manage user feedback settings"
- "How can I disable public projects?"

These sit alongside the Education features that administrators choose and configure, such as project sharing, connectors, and web search.